# Three Code Mode reasons: saved answer, organization settings, HIPAA

`couldn't save your answer`, `your organization's settings don't allow it`, and `it isn't offered yet to organizations under HIPAA` are reasons Claude Code can give after `Code Mode (experimental) isn't available`. Code Mode is the feature in which Claude makes tool calls from JavaScript it writes. For the first, make `~/.claude.json` writable. For the second, ask your administrator about the managed setting. For the third, turn off Code Mode to stop seeing the line.